Noor, an observability engineer, wants a dashboard showing how often Claude's chart work in Excel fails across her company, but she doesn't know where such data would arrive.

Claude for M365 records it in trace fields about Claude's scripts and failed tool calls: whether an Office.js script that Claude asks to run in the Excel add-in's chat contains `.charts`, and, where an error reports them, the Office API's error code and whether a chart object caused it. These fields go wherever the add-in sends its other traces. While the add-in has a custom OpenTelemetry collector's settings loaded, that destination is the collector.

If Noor's collector is named in an administrator-managed settings document, such as the one the Enterprise Admin Console delivers, it also gets the fields on log records, even with traces off. The `agent.tool_execution` table in "Configure a custom OpenTelemetry collector" lists them.